`memory_id` is an optional query parameter of List Memory Versions, the beta Amazon Bedrock endpoint for Claude Managed Agents memory stores. It takes a memory ID that begins with `mem_` and restricts the results to versions of that one memory. The filter follows renames, so versions written under an earlier path still match, and it keeps working after the memory has been deleted.

```http
GET /anthropic/v1/memory_stores/{memory_store_id}/memory_versions?memory_id=mem_011CZkZ9X2dpNyB6YbtxvB6e
```